**We lost half a conversation after a "successful" compaction**

*Postmortem time. The call came back 200, our code dropped the old messages, and then there was no summary to put in their place. How?*

Your code trusted the status line. In the Claude API's on-demand compaction beta (`compact-2026-09-04`), a 200 is returned even when the summary couldn't be written. In that case `content` is empty, no `compaction` block exists, and `stop_reason` is whatever the underlying summarization call ended with (`max_tokens` or `refusal`, for example) instead of `"compaction"`. Drop the summarized messages only once you hold the signed `compaction` block. If it is missing, keep the full history, then either retry as the stop reason suggests or carry on without a summary.